**How many tenant administrators should a Claude for Government tenant have?**

*It's just me running our Claude for Government deployment at the moment. Is one tenant administrator enough, and where can I check who else has that access?*

One is fewer than recommended: keep at least two tenant administrators. These are the people who manage the tenant, meaning your agency's deployment with all of its organizations, as opposed to owners, who manage their own organization. To see the current list, sign in to the web portal, select **Switch to tenant view** in the footer, and open **Admins** under **Settings**. If that page shows only your name, your tenant is below the recommended minimum of two.